**`@zoom/videosdk`**

`@zoom/videosdk` is the NPM package for the Zoom Video SDK for Web, Zoom's SDK for building custom video experiences in the browser. The Zoom plugin for Claude marks NPM as the recommended installation method:

```bash
npm install @zoom/videosdk
```

In a project that uses a bundler, the package is imported under the name `ZoomVideo`:

```javascript
import ZoomVideo from '@zoom/videosdk';
```

The imported object then creates the client with `ZoomVideo.createClient()`.